A procurement officer has a spreadsheet of AI models sorted by price per token, the unit of text that models are billed by, and she is about to recommend the cheapest row. Abhinay Kathuria, Director of AI/ML at Zendesk, argues against that method when he talks to Zendesk customers. "You can't just look at token price in isolation," he said. "You have to look at the cost per task." The argument comes from Zendesk's model testing for its custom agents. There, Claude Sonnet 4.6 needed fewer steps to reach a decision, and Kathuria said a competitor model might take four or five planning turns to reach the same conclusion. Following his advice, the officer would compare what each model costs to finish a whole task.